**Q: A colleague told me one Zoom classic scope reads both agent and consumer routing profiles in Contact Center. Is that true?**

Your colleague is right. Zoom Contact Center's APIs name two kinds of routing profile, agent and consumer, and the classic OAuth scope `contact_center_routing_profile:read:admin` is associated with the read APIs for both. Its description is "View routing profile information."

The `classic-scopes.md` reference in the Zoom plugin for Claude, part of the anthropics/knowledge-work-plugins repository, lists four APIs under the scope:

- Get an agent routing profile
- List agent routing profiles
- Get a consumer routing profile
- List consumer routing profiles